**Onboarding a second customer after the first one leaves**

Saving setup time by recycling a departed customer's resources doesn't work with Enterprise Frontier Safeguards (EFS) on Claude Platform. Safety data follows the original arrangement, which means that the newcomer's data would go to the bucket and key held by the customer who left. No edit fixes this, because Claude Platform offers no way to swap or clear the customer on a linked workspace. Treat the linked workspace and its user profile as belonging to their first customer for good.